A student has written her first Model Context Protocol (MCP) server and wants two things: something to test it with, and later a library for building her own agent. She is unsure where to look in a long list of client names.

The community-maintained MCP Extension Support Matrix, which shows which clients support each official MCP extension, sorts clients into categories. Host applications are apps where people use MCP servers directly, such as chat assistants, IDEs and coding agents. Developer tools are for building, testing and debugging MCP servers, and include Postman, MCPJam, MCP Inspector and the mcpc MCP CLI. Frameworks and SDKs are libraries for building your own MCP client or agent. She reads the developer tools table for testing now, and the frameworks and SDKs table when she starts on the agent.